A consultancy on a Team plan shares its Slack with freelancers and has Slack Connect channels with clients. The Owner wants only the firm's own staff giving Claude work.

On the Claude Tag page (Claude Tag is Claude working in Slack channels), she clicks `Edit` on `Who can tag Claude`, chooses `Only members of your organization`, and clicks `Save`. Then only Slack users who have connected a Claude account in the organization can use it. On Enterprise the option is `Only roles with Claude Tag access`, and the person's role must also grant Claude Tag access.

A gap remains on a Team plan: people from another company can sometimes still use Claude Tag in a Slack Connect channel. Setting `How should Claude work in channels with guests` to `Restrict` stops Claude Tag answering there.